Sessions in Claude Managed Agents (beta) are stateful resources, so their transcripts remain until you delete them. Managed Agents is not eligible for zero data retention (ZDR). The sole exception is self-hosted Managed Agents under Legacy ZDR. This eligibility status also covers session threads, the per-agent threads of a multiagent session.